Tom's script sends Claude one request with his library catalog tools and prints the reply. Often the reply is only a request to call a tool, and the script ends without an answer.

He needs a loop, and `agent_loop(prompt, tools)` in the Claude Cookbook "Tool evaluation" notebook (September 10, 2025) shows one in the Anthropic Python SDK with `model = "claude-sonnet-4-6"`. `EVALUATION_PROMPT` is the notebook's system prompt.

```python
messages = [{"role": "user", "content": prompt}]
response = client.messages.create(
    model=model,
    max_tokens=4096,
    system=EVALUATION_PROMPT,
    messages=messages,
    tools=tools,
)
messages.append({"role": "assistant", "content": response.content})

while response.stop_reason == "tool_use":
    ...  # run the tool, append its result, call the API again
```

Each pass runs the requested tool, appends the result to `messages`, repeats the same `client.messages.create` call and appends the new assistant content. The loop ends once `stop_reason` has any value other than `"tool_use"`.